An MCP server that derives its public URL from incoming headers needs the tunnel hostname written into its own configuration when it runs behind a Claude Enterprise MCP tunnel. The `Host` header holds the route's internal host and port, and forwarding headers don't arrive. The tunnel's proxy inserts none, and it strips `Forwarded`, `X-Forwarded-*`, `X-Real-IP`, `Cookie`, and headers like them.